**Questions and answers: timing facts in Claude for Manufacturing**

*What is Claude for Manufacturing?*
It is a plugin published in Anthropic's claude-plugins-official GitHub repository, with skills for plant tasks that include quoting make-to-order jobs, writing nonconformances and 8Ds, diagnosing breakdowns and reporting morning numbers. Its README describes it as a reference implementation that is not actively maintained or monitored, provided AS IS and without warranty.

*Does the `root-cause-capa` skill ask about timezones at each investigation?*
No. It tells Claude to read the `## Plant context` block, which holds what the `onboarding` skill already established, rather than ask again.

*Which timing facts does Claude read from that block?*
There are three. The first is the timezone of each data source and whether its timestamps are zone-aware or naive, meaning without a zone. The second is the production-day boundary with the cross-midnight attribution rule. The third is the observed clock skew from the offset self-check.

*Why does the cross-midnight rule matter?*
A shift spanning midnight is assigned to a single production day, and each plant's rule for choosing the day is captured during `onboarding`. According to the skill's time-alignment reference, an incorrect rule puts night-shift events on the wrong day and silently inverts clustering by shift, so an apparent gap between shifts is only a bookkeeping artifact.

*What is the classic form of timestamp misalignment?*
The reference points to a one-hour daylight-saving offset between plant systems, and remarks that the error is invisible for exactly half the year.